`flatten_asm`, from the flattening guide of the instrument-data-to-allotrope skill in the bio-research plugin (anthropics/knowledge-work-plugins), gathers shared metadata once per technique document in the ASM JSON. It reads `measurement-aggregate-document`, keeps `analyst` as `analyst`, renames `measurement-time` to `measurement_datetime`, and merges both with `device_info`, the instrument columns, into a dict called `common`. Each entry in the `measurement-document` list starts its row as a copy of that dict:

```python
meas_agg = doc.get("measurement-aggregate-document", {})

common = {
    "analyst": meas_agg.get("analyst"),
    "measurement_datetime": meas_agg.get("measurement-time"),
    **device_info
}

for meas in meas_agg.get("measurement-document", []):
    row = {**common}
```